**Prompt caching in Claude Code across providers**

Prompt caching works the same way on most of the providers that Claude Code can authenticate through. Amazon Bedrock is the exception: there, support for prompt caching varies by model. A team that runs Claude Code with `CLAUDE_CODE_USE_BEDROCK` set, using Claude models from the Amazon Bedrock model catalog, should confirm support for the specific model it has chosen.